**Classify in one request, generate in the next**

An application can keep the decision about what kind of content is wanted apart from the writing of that content. It asks Claude, in an initial request, only to label the user's topic with a content type. That label determines which category-specific prompt goes into a second request, and the second request is the one that produces the output for the user. Two separate calls to Claude, categorization followed by specialized processing, make up the two-step process of a routing workflow.